**Routes or Highlights? Comparing the Two Tools of the komoot Connector for Claude**

The komoot connector gives Claude exactly two tools:

- `find_routes_by_location`
- `find_highlights_by_location`

Both names end in `by_location`, and they differ in the kind of thing being found. A route is a way to travel for a given activity, while a highlight is a single place of interest.

| | Routes | Highlights |
|---|---|---|
| Tool named for it | `find_routes_by_location` | `find_highlights_by_location` |
| What Claude can find | Hiking, cycling, running and mountain biking routes | Places such as viewpoints, summits, waterfalls, cafés and mountain huts |

On the route side, Claude draws on komoot's library of routes, which komoot's listing in the Claude marketplace calls "community-verified". A question about where to run near a town, or where to ride a mountain bike in a particular area, belongs here, since running and mountain biking are among the four named activities along with hiking and cycling.

On the highlight side, the subject is a spot to visit. Someone asking for a waterfall, a summit or a viewpoint near a location is asking about highlights, and so is someone looking for a café or a mountain hut. Those five types are offered as examples of highlights, so the category is not limited to them by the listing's wording.

A request can involve both kinds of content. Wanting a cycling route and also a café in the same area is a routes question and a highlights question together, and the connector has a tool named for each.